**MCP Inspector CLI flags that choose what to invoke**

`--method`, `--tool-name`, `--tool-arg`, `--tool-args-json`, `--uri`, `--cursor`, `--prompt-name`, `--prompt-args`, `--event-name`, `--event-arg`, `--log-level`, `--metadata`, `--tool-metadata` and `--rename` form the "what to invoke" group of MCP Inspector flags. All of them belong to the CLI client, selected with `mcp-inspector --cli`. The CLI owns the Inspector's entire scripting surface, so the web and TUI clients do not define these flags.

```bash
mcp-inspector --cli node build/index.js --method tools/list
```